**Q: What is the data-consolidate dataset organized around? And we have "work orders" in both production and maintenance, so do those end up mixed together?**

The `data-consolidate` skill in the Claude for Manufacturing plugin builds its dataset around five anchor entities, the records that everything else is joined to: part, production work order, sales order, lot and asset.

Your two kinds of work order stay separate. The skill keeps production work orders distinct from maintenance work orders because the two systems use the same word for different records. The production work order is the one that serves as an anchor. Maintenance work orders come from the CMMS, the plant's maintenance system, along with its assets, and they are not treated as production work orders.